# How to Work Through the Claude Enterprise Deployment Course

These steps describe how to take "Deploying Claude Enterprise with Confidence," the Claude Academy course about the five decisions that shape a Claude Enterprise rollout.

1. **Set aside the time.** There are 14 lessons, which run about 2.5 hours. The course also has 1 quiz and a completion badge.

2. **Start the work-along companion in Lesson 1.** The companion is the record of what you decide and who owns each decision. Lesson 1 introduces it, and you add to it lesson by lesson.

3. **Follow the three steps in each decision lesson.** The pattern is the same every time. The first step is "your decision," the second is "the choices you can make," and the third is "if you change this later."

4. **Look at Pluto before you choose.** Pluto is a fictional company that serves as the running example from start to finish. Each decision appears on this concrete organization before you make it for your own company.

5. **Write down the choice and its owner.** After you decide, enter both in the companion.

6. **Use the finished companion at kickoff.** Once filled in, it is your rollout plan. You keep it, and you walk your stakeholders through it at kickoff.